REVIEW.md in anthropics/anthropic-sdk-python has a "Don't report these" list. Reviewers should not report a missing runtime check of an API response, a missing runtime type check of input the caller's types cover, or missing client-side validation, and should not suggest one as an idiom or for robustness. Two exceptions apply: a value that decides a security or permission question, and reading into an error body that may not be an object where that read would otherwise throw, with the fields it reads still passing through as-is. What an application can do to its own process, credentials or telemetry is also not reported.